**Q: I have a file ID from my Claude Managed Agents work and only want information about the file, not its contents. Is there a separate call?**

There is. The Files API has a Get Metadata operation at `GET /v1/files/{id}`. In the TypeScript SDK, the method is `retrieveMetadata` in the beta files namespace:

```ts
const metadata = await client.beta.files.retrieveMetadata(id);
```

Watch the path if you write raw HTTP requests, since three operations look alike. `GET /v1/files/{id}` returns metadata, `GET /v1/files/{id}/content` downloads the content, and `DELETE /v1/files/{id}` removes the file. The SDK names for the last two are `client.beta.files.download(id)` and `client.beta.files.delete(id)`.